**Q: Can I treat effort as a spending cap for cost forecasting, like "low equals at most N tokens"?**

No. Claude's effort parameter is a behavioral signal, not a strict token budget, so a level doesn't correspond to a fixed number of tokens. At a lower level, Claude still thinks when a problem is difficult enough. It simply thinks less than it would have at a higher level. Token use at `low` therefore still varies with how hard the requests are.

What effort does give you is control over depth. On models where adaptive thinking is available, effort is the recommended way to steer how deeply Claude thinks. In the Messages API you set it with `output_config.effort`.